**How to check the address, coverage and state of an Anthropic telemetry destination**

These steps use `anthropic_telemetry_destination`, a data source in the public beta Anthropic Terraform provider. It describes an OpenTelemetry destination, which is an OTLP/HTTP endpoint belonging to an organization. A workspace's spans go to every enabled destination that covers it.

1. **Identify the destination.** Set the required `destination_id` to the destination's ID, which has the form `tdst_...`.

2. **Work out the trace address.** Read `traces.endpoint_url` first. A value there is the full URL that the API posts traces to, returned exactly as registered. If the field is `null`, the destination has no such URL, so take the top-level `endpoint_url` and append `/v1/traces`. With an illustrative base URL of `https://otel.example.com`, traces would go to `https://otel.example.com/v1/traces`.

3. **Look at coverage.** The read-only `workspaces` attribute says which of the organization's workspaces the destination covers. Its nested attributes are `all`, `exclude` and `include`, each read-only, and the schema lists no fields beneath any of them.

4. **Look at state.** The `state` attribute says whether the destination receives deliveries. The schema lists no fields under `state.enabled`. It also lists none under the four disable reasons: `state.disabled.reason.caller`, `state.disabled.reason.invalid_address`, `state.disabled.reason.redirect` and `state.disabled.reason.sustained_failure`.

5. **Act outside Terraform if the API disabled the destination.** Terraform does not change `state`, so use the Console or the API to enable it again. Running `terraform apply -replace` also gives an enabled destination, but it deletes the old one first, so export stops if the API refuses the new one.